`attestation_not_enabled` is the `status` of a manual control that nobody can attest to. In the Compliance API's Security posture response it is rated `not_attested`, yet the Security posture page shows it as Descriptive and does not count it. Entries with `rating` `descriptive` are likewise in neither the passed number nor the total. Inspect those `descriptive` entries for `status` `not_evaluated`, since that rating can hide a control that could not be read.